Crunched, the Claude-based AI Excel analyst, gave one real estate investor a 10x speed improvement, according to Anthropic's case study. A deal-specific task that combined automated model building with web-based company research dropped from 10 hours to 1 hour. The case study's headline figure describes the core workflows of a $100M real estate transaction analysis going from 10+ hours to 1 hour, and names tenant research, valuation model building and analysis error validation as those workflows.